Two colleagues at a marketing agency share a terminal workflow and disagree about one small thing. Lucas likes dropping little pictographs into his prompts without leaving the keyboard. Farah finds the suggestions distracting and wants them gone.

Claude Code 2.1.217 serves both of them. It added emoji shortcode autocomplete in the prompt input, where a shortcode is a name wrapped in colons. Typing `:heart:` inserts ❤️. Typing only the start, such as `:hea`, brings up suggestions, which is what Lucas uses when he can't recall a full name.

Farah turns the feature off with the `emojiCompletionEnabled` setting, which Claude Code 2.1.217 named as the way to disable emoji completion. Lucas leaves it as it is and keeps typing shortcodes.